A bookkeeping assistant built on the Claude API reconciles a month of expenses through several steps. Its developer worked hard to make a progress message appear quickly, but users still say it drags, because they can do nothing until the reconciled list is ready. For a chat or agent whose user wants the finished result, the latency that usually matters is the whole task's time.

The `/claude-api latency-optimize` workflow uses this as its default for that kind of application and states it as an assumption. The corresponding metric is time to last token (TTLT), which runs until the full task is finished and includes every model call and tool run. When the workflow asks which latency metric matters most, it puts the option that fits the application first, so here she can accept "Time to last token, TTLT".